**Q: Google Cloud, Anthropic managed. How do I retrieve a deployment, and where does the workspace ID go?**

It goes in the URL path, along with your Google Cloud project. To call Get Deployment from the Managed Agents beta on Google Cloud (Anthropic managed), send the request to `claude.googleapis.com` and authenticate with a gcloud access token:

```bash
curl https://claude.googleapis.com/v1/projects/$ANTHROPIC_GOOGLE_CLOUD_PROJECT/locations/global/workspaces/$ANTHROPIC_GOOGLE_CLOUD_WORKSPACE_ID/invoke/v1/deployments/$DEPLOYMENT_ID \
    -H 'anthropic-version: 2026-10-21' \
    -H 'anthropic-beta: managed-agents-2026-04-01' \
    -H "Authorization: Bearer $(gcloud auth application-default print-access-token)"
```

The path names the project, the `global` location and the workspace, then continues after `/invoke` with the usual `/v1/deployments/{deployment_id}`. The bearer token comes from `gcloud auth application-default print-access-token`. This request sets no `anthropic-workspace-id` header, unlike the Claude Platform on AWS version.